**Q: If I trace indemnity through several amendments, I expect an entry for every amendment, including "no change" ones. Is that how amendment-history works?**

No. Mode 2, the provision trace in the amendment-history skill (commercial-legal plugin, Anthropic's claude-for-legal repository), tells Claude to show only what changed and to skip entirely any amendment that left the provision untouched. A trace can be requested like this:

```
/commercial-legal:amendment-history --provision indemnity
```

The output first quotes the original language exactly, with a one-sentence plain-English gloss. Each amendment that touched the clause gets exact "Was" and "Now" quotes plus one sentence on the practical effect for the parties. The trace then states the "Current controlling language", giving its section, source document and date.